**Q: Jira Cloud: sending a null `accountId` clears the assignee, yes?**

Yes. `PUT /rest/api/3/issue/{keyOrId}/assignee` sets an issue's assignee, and the value of `accountId` (Jira Cloud's identifier for a user) decides the outcome. The endpoint reference in the `jira-api` skill of Anthropic's anthropics/claude-tag-plugins repository shows three possible bodies.

This one assigns a specific user:

```json
{"accountId":"..."}
```

A null value unassigns the issue:

```json
{"accountId":null}
```

The value `"-1"` assigns it automatically:

```json
{"accountId":"-1"}
```

Note that `null` is written without quotation marks, while `"-1"` is a quoted string.